The **Skip reviews of Steward's own pushes** switch, which has Code Review skip pushes from Claude Code's PR Steward, is at **Organization settings > Claude Ship**. Code Review and PR Steward both need to be on. The organization-wide switch sits under the **Steward** switch, and a per-repository one is reached by clicking **Edit** beside the repository. A repository's choice overrides the organization's setting. Skipped commits can merge unreviewed, so require an approval after each push with branch rules first.